Work that you haven't committed yet still counts when Claude Code reviews your branch in the cloud. Staged and uncommitted changes in the working tree are included, alongside the difference between the current branch and the repository's default branch. One category needs attention: if the uncommitted changes touch files whose names look like credentials or keys, for example `.env` or `*.tfvars`, the rules for uploading a local repository to a cloud session apply to them. This is the scope of ultrareview, the deeper review launched with `/code-review ultra`.